**Q: How do I know the voice guide Claude made is any good before it gets saved?**

You test it on a sample. The `/org-voice-guide` skill in Claude for Nonprofits, used in Claude Cowork, writes a short sample in your organization's voice and saves the guide once you confirm that the sample sounds right. Read the sample out loud. If part of it doesn't sound like your organization, tell Claude which part and give feedback before you approve. Claude then offers to share the finished guide with your team and to add it to your records map, the list of where your organization keeps each kind of record. That lets the other skills use your voice in future drafts.